# Google Drive integration events in the Claude Compliance API

The Claude Compliance API lists an organization's activity through `GET /v1/compliance/activities`, which returns activity objects in a `data` array. Three activity types follow a Google Drive integration over time.

When the integration is enabled for the organization, the feed records `claude_gdrive_integration_created`. Its required `integration_id` is a tagged ID that looks like `claude_sync_source_01HX...`. The optional `folder_id` identifies the Drive folder that the integration is connected to, when that folder is known. This activity also has an optional `attestations` array of objects, a field that the other two Drive activities do not list.

A change to the integration's configuration appears as `claude_gdrive_integration_updated`. Here too `integration_id` is required, while `folder_id` is optional and can be null.

Despite its name, `claude_gdrive_integration_deleted` is defined as the integration being disabled for the organization. It reports the `integration_id` and, when known, the `folder_id` of the folder that the integration had been connected to.

All three types share a set of fields with the feed's group activities. The `actor` field is required and takes one of several shapes, among them `APIActor`, `UserActor` and `UnauthenticatedUserActor`. The `type` field is optional, and its default is the activity's own name. Both `id` and `created_at` are optional strings, and `organization_id` and `organization_uuid` are optional strings that can also be null.

Because `integration_id` is required on all three types and `folder_id` is not, `integration_id` is the field to use when joining the events of one integration into a history.